Several hundred employees at an engineering firm sign in to the Claude add-in for Office with their Claude Enterprise accounts. Ingrid, the organization administrator, dreads visiting each team's machines to redirect the add-in's traces to the firm's monitoring server.

One setting covers everyone. In Claude Enterprise (OAuth) organizations, an organization administrator configures the custom OpenTelemetry collector for Office agents in the Claude.ai admin console under **Organization settings > Office agents**, and it applies organization-wide.

Ingrid has two settings to fill in. `otlp_endpoint` is the collector's base URL, to which the add-in appends `/v1/traces`; HTTPS is strongly recommended. `otlp_headers` is optional and holds authentication headers formatted per the OpenTelemetry spec:

```
key1=value1,key2=value2
```

The protocol must be HTTP-based OTLP, since gRPC is rejected at configuration time. After the endpoint is configured, spans go exclusively to the firm's collector and aren't dual-sent to Anthropic.